**`system.message` as the first event when creating a Claude Managed Agents session: allowed?**

It isn't allowed. A session's `initial_events`, the optional list of events sent when the session is created, accepts only `user.message` and `user.define_outcome` in Claude Managed Agents (beta). `system.message` falls outside that pair.

The confusion is understandable if you've worked with scheduled deployments, because they have a field with the same name, and their `initial_events` do accept `system.message`. The session field is narrower, so an event list written for a scheduled deployment needs its `system.message` entries removed before you reuse it in a session create request. Validation of the list is all-or-nothing: one event that fails causes the whole request to be rejected, and no session is created.